Claude Whiteboards is a shared board where a team brainstorms with Claude, and Anthropic's changelog names three things Claude can do on it. Claude can map out a plan. It can take the notes that everyone has added and group them by theme. It can also turn the board into a doc or a deck.